**Our logs just say "refusal", which tells support nothing. What more can I pull off the response object in C#?**

Log `StopDetails`. When `StopReason` is `"refusal"`, a Claude API response includes this structured object, and the Anthropic C# SDK exposes two useful fields on it: the refusal's category and an explanation.

```csharp
if (response.StopReason == "refusal" && response.StopDetails is { } details)
{
    Console.WriteLine($"Refused [{details.Category?.Raw()}]: {details.Explanation}");
}
```

The condition does two jobs: it confirms the stop reason, and the `is { } details` pattern binds the details only when they are present. Read the category as `details.Category?.Raw()`, keeping the `?.`, and read the explanation as `details.Explanation`.